**Where to learn what generative AI is**

Someone who wants to define generative AI, explain what separates it from other types of AI, and recognize its key characteristics and technological foundations can find a lesson aimed at exactly those skills. Claude Academy offers it within the AI Fluency Framework Foundations course, under the title "Generative AI fundamentals." The lesson includes a video of the same name.